**My usual habit is to install the latest Playwright at the start of every job. Fine to do that in a Managed Agents cloud sandbox? I'd also like to test in Firefox.**

Skip that install. Claude Managed Agents (beta) cloud sandboxes, which serve `cloud` environments on Anthropic-managed infrastructure, already contain Playwright for Python and Node.js together with a Chromium browser. A different Playwright version would search for a browser build that the sandbox doesn't have, so stick with the pre-installed packages.

On Firefox, the sandbox doesn't include it, and WebKit is absent too. Chromium is the browser that the pre-installed Playwright uses, so plan the agent's browser automation around it.